A session that writes a file system monitor or a gpg program into `~/.gitconfig` or `.git/config` can't get it run by git in a `checkout` or `post-session` hook on a Claude Code self-hosted runner at v2.1.280 or later (a public beta for Team and Enterprise plans). The runner chooses the gpg paths itself and blanks the monitor. The keys it fixes for this are `gpg.program`, `gpg.openpgp.program`, `gpg.x509.program`, `gpg.ssh.program` and `core.fsmonitor`.